**Reading Inference hooks test failures by what they point to**

The **Test connection** control for Inference hooks, a Claude Enterprise feature, sends a synthetic prompt to an organization's AI security server and expects an allow or deny verdict. Its common failure results can be sorted into four groups.

The first group concerns the address as written. A valid endpoint is an `https://` URL on port 443, on a publicly routable host, reachable without redirects. "URL rejected" means that the URL failed a structural check. "Private or internal IP" means that the host in the URL is a private or internal IP address, an IPv6 address, or `localhost`. A reverse tunnel is no way around this: ngrok and similar services are blocked by Anthropic's network policy, so the server belongs on a domain the organization controls.

The second group has a single member. "Signing secret required" appears when the organization has no signing secret, which would leave the test unsigned. Clicking **Generate secret** under **Request signing** and repeating the test resolves it.

The third group concerns the network. "Transport error" covers a failure of DNS resolution, of the TLS handshake, or of the connection itself. It is also the result when a hostname resolves to a private address, a case easily confused with "Private or internal IP".

The last group concerns the verdict. "Timeout" means that none arrived within the timeout. "Non-200 status" means that the server replied with a status other than 200; verdicts must be HTTP 200, and a redirect is not followed and counts as a failure. "Unparseable response" means that a reply arrived but its body was not a valid verdict.